# Observe mode and enforce mode compared

The pull request review crew (`pr-review-crew/` in anthropics/claude-quickstarts) has two modes when it runs in GitHub Actions. Observe mode is the default, written `mode = "observe"` in `crew.toml`. The crew's CI README advises a few weeks of it before enforce mode is turned on, with the closest attention on pull requests that would have gone through with no person.

| | Observe mode | Enforce mode |
| :- | :- | :- |
| People | The comment and `report.json` say how many people the crew would ask for, and branch rules stay as they are. | The write job asks for reviewers and sets the check `review-crew / people`. |
| The crew's check | It stays green whatever is found. A run that stopped early or reached its cap passes with a warning. | It fails on a finding at or over the score line, as the command line's exit code says. |
| Fixes | None are offered unless `offer_fixes = true` is set under `[review]`. | They are offered unless `offer_fixes = false` is set. |
| The recount job | It does nothing. | It counts approvals again on each review and each edit of the pull request. |

The exit codes are 0 for nothing found, 1 for a finding, 2 for stopped and 3 for the cap.

In both modes the write job, which holds the write token, has no model key and runs none of the pull request's code, records the mark check for the head and updates the crew's one comment. Offered fixes arrive as suggested changes or as one stacked pull request. When an observing crew offers nothing, its comment lists each finding anyway, and the fixes and their tests are in the run's artifact.

Two more jobs sit beside these in `review.yml`: dismiss starts on a comment beginning `/crew dismiss`, and queue runs in a merge queue.